**We use Claude on Google Cloud. Can the server reroute refused requests for us?**

That depends on which offering you mean. Server-side fallback retries a request that Claude Fable 5.2 refused on another model, and it is in beta on the Claude API and on Claude Models on Google Cloud (Anthropic managed). That list names the Anthropic managed offering, so check whether you use it or Claude Models on Google Cloud (Google managed).

Two more routes lead to the same goal. The SDK middleware can retry a refused request on another model, or you can write the retry yourself. A refusal is recognizable as HTTP 200 with `stop_reason: "refusal"`.